Results returned by client tools can supply URLs for web fetch in a Claude Messages API request, and a developer has four ways to scope that: take URLs from all client tools, from none, from only the named ones, or from all except the named ones. Names in those lists come from the request's `tools[]`. The setting is `client_tool_results`, inside `url_sources` on the `web_fetch_20250910` tool. This example excludes an illustrative client tool called `read_notes`:

```json
{
  "type": "web_fetch_20250910",
  "name": "web_fetch",
  "url_sources": {
    "client_tool_results": {
      "type": "except",
      "tools": [{"type": "tool_reference", "name": "read_notes"}]
    }
  }
}
```